Unit tests pass for a car-rental damage-report tool, yet real notifications from Claude Managed Agents trigger nothing. The hand-written fixture is the cause: it puts `"type": "session.status_idled"` at the top of the JSON, and the handler was written to match it.

A real Managed Agents webhook body has two fields called `type`. The outer one holds `"event"`. The name of what happened sits one level down, in `data.type`, and `session.status_idled` there means the agent is awaiting input or has paused at its session budget. The fixture needs both levels, and the handler branches on the inner field. In the Python SDK, with `event` returned by `client.beta.webhooks.unwrap()`:

```python
data = event.data
match data.type:
    case "session.status_idled":
        session = client.beta.sessions.retrieve(data.session_id)
```

Subscriptions in the Console, under Manage -> Webhooks, are also chosen per `data.type`, and an endpoint receives only the types it subscribed to.